# Worked example: taking a citation problem through FSIG

An engineer notices that figures returned by a Model Context Protocol (MCP) tool lose their citations by the time a client presents them. She raises this with the MCP Financial Services Interest Group (FSIG).

**Scope check.** The topic fits. FSIG covers data lineage and citation, which means identifying how clients can trace financial data returned through MCP back to where it came from and preserve citations when presenting it. A neighboring in-scope topic is data handling: what information a client needs when a tool result contains data subject to usage or redistribution restrictions.

**Existing tools first.** By default, FSIG begins by looking at how current MCP primitives and publicly shareable industry patterns address the problem. Participants collect comparable use cases from several institutions, document the constraints they have in common, and share public examples that combine existing primitives with complementary implementation patterns inside the current spec. They look for a reusable pattern, and they avoid both a prescription tailored to the engineer's own institution and protocol development that duplicates other work.

**Referral.** Suppose part of the problem survives that review. FSIG brings the unresolved protocol gap to the Working Group (WG) responsible for the relevant technical scope.

**SEP input.** If the gap calls for an SEP, a proposal for a standards-track protocol change, FSIG contributes problem statements, use cases, implementation experience and draft proposals in collaboration with the relevant WG. It does not sponsor the SEP independently, and it does not take over the WG's delegated technical decision-making and delivery role. Any exploratory solution or extension that FSIG produced along the way may still inform what the WG does.